**"couldn't check its repository" in `main.log`**

"couldn't check its repository" is a message that Claude Desktop on 3P writes to `main.log` about a git plugin marketplace, the `marketplace.json` catalog from which an organization distributes plugins. It reports that the git host gave no clear answer on whether the repository is private. For a marketplace without a pin, the consequence is that Claude Desktop skips all automatic installs and updates from it. Plugins already on a user's device are kept, and the user can still install or update plugins by hand.